Bringing your own CA is an option for a Claude Enterprise MCP tunnel, where CA stands for certificate authority. On Helm, that CA is kept in a Kubernetes Secret such as `tunnel-ca`, whose name changes when you replace the CA. When the tunnel is served from several clusters, each with its own install of the tunnel stack, the best practice is for those clusters to use this same CA. Doing so leaves space on the tunnel for a later CA replacement, because a tunnel holds two CAs at most and every install with a setup token adds one.